`"truncated": true` appears on a tool block in a Compliance API remote session transcript (Claude Enterprise only) when either byte cap, `tool_use_input_max_bytes` or `tool_result_max_bytes`, cut the block off. The input of a truncated `tool_use` block is not valid JSON. Parse tool inputs only from blocks that were not truncated, or raise the cap and fetch the transcript again.